A freelancer building a birdwatching log app signed up for the Claude Console alone and uses Claude Code daily. He wants to chart his sessions and estimated costs with a small script, but he can't find any way to create the admin key the request needs.

His account type explains it. An individual Claude Console account can't create an Admin API key, and the Claude Code Analytics API, which serves daily Claude Code usage metrics, requires Admin API credentials. An individual account must first set up an organization on the Organization settings page in the Claude Console, at `platform.claude.com/settings/organization`.

Once the organization exists, the Admin API can be used with it. His script then sends a Console Admin API key in the `x-api-key` header to `https://api.anthropic.com/v1/organizations/usage_report/claude_code`, with the day he wants in `starting_at`.